**Questions and answers about Claude Motion to Mirage**

*Which tool does the Claude Motion to Mirage plugin provide?*

It provides `import-claude-motion-from-url`. The identifier is written in lowercase, with its five words joined by hyphens.

*How many tools come with the plugin?*

There is exactly one. The Tools list for Claude Motion to Mirage contains `import-claude-motion-from-url` and nothing else.

*Someone has a Claude Motion video and wants to keep editing it in Mirage. Does this plugin fit?*

Yes, that is the case it is listed for. Claude Motion to Mirage brings a Claude Motion video into Mirage so that the video can be edited further in Mirage.

*In which product does the further editing take place?*

The editing is done in Mirage. The plugin's part is the import that puts the Claude Motion video there.

*Where is the plugin listed?*

Claude Motion to Mirage appears among the plugins in the Claude marketplace on claude.com. Its page shows the tagline "Import a Claude Motion video into Mirage" and an "Add to Claude" link.

*Are the plugin's name and the tool's name the same?*

No, they differ. The plugin is called Claude Motion to Mirage, which names both products, while its tool, `import-claude-motion-from-url`, names Claude Motion but not Mirage.